A contractor named Owen works for three clients, and none of them hosts code on github.com. One uses GitLab, one uses Bitbucket, and one runs GitHub Enterprise. He wants to hand Claude Code a link to a proposed change from any of them, and he is tired of short issue references in the output leading to the wrong website.

Claude Code 2.1.119 addressed both points. The `--from-pr` command-line flag now accepts GitLab merge-request URLs, Bitbucket pull-request URLs and GitHub Enterprise PR URLs, so Owen can pass a link from any of his clients' hosts.

The release also changed shorthand links of the form `owner/repo#N` in output. They used to point at github.com in every case. From 2.1.119 they use the host of the git remote, so a link shown in the GitLab client's repository goes to that remote's host.